**`timeout(Duration)` and its effect on streaming in the Anthropic Java SDK**

A whole-request `timeout`, for example `Duration.ofSeconds(30)`, is not restricted to non-streaming calls in the Anthropic Java SDK. It bounds streams from the Claude API as well: any stream that runs longer than the given duration is ended. This limit on total length is a different thing from the no-data limit, under which a started stream fails after 5 minutes of receiving nothing.